Nothing in Claude's suggestions was wrong, exactly, but immunologist Farah felt that she could have guessed all of them. She had asked only how her list of ideas might be improved.

The Claude Academy course AI Fluency for Scientists (beta) has learners produce this effect on purpose in lesson 15, "Treat the first output as a draft". The deliberately vague prompt is:

```
Show me the five experiments in my experiments file. Then tell me how you would improve these experiments.
```

The lesson tells learners that the resulting recommendations are probably fine, but generic. Its explanation is that they are statistically the most likely improvements, which does not make them the best ones. Farah's next move under the lesson is to think on her own about which experiment is weakest and what is wrong with it, then give Claude that specific feedback.